Who ran a session, in which organization, workspace, and product, and when: these fields answer that for a Claude Enterprise user's on-machine conversation.

```json
{
  "type": "compliance_local_session",
  "id": "clls_01HxKpLmNoPqRsTuVwXyZaBc",
  "organization_uuid": "9a1e0000-0000-0000-0000-000000000000",
  "workspace_id": "wrkspc_01SvYKoWVRVHoEbwESNvzYdR",
  "user": {
    "id": "user_01GpKpLmNoPqRsTuVwXyZaBc",
    "email_address": "engineer@example.com"
  },
  "product_surface": "cowork",
  "created_at": "2026-07-09T14:02:11Z",
  "updated_at": "2026-07-09T14:02:38Z",
  "tags": {
    "cost_code": "CC-4410"
  }
}
```

Other records may show `null` for the workspace ID or the email address, and `{}` for tags. Objects of this shape fill `data` in a Compliance API local session list response.